Kenji joined a logistics company on Monday. His Slack sidebar shows twenty channels, a very long thread about a warehouse move, and a planning meeting on Thursday that he is expected to contribute to. Scrolling back by hand is taking his whole day.

Claude Tag, which brings Claude into Slack when a user tags it in a thread, covers each of these needs. For onboarding, Claude can review channel history to help him understand ongoing projects. It can summarize the warehouse thread, break down the complex parts of the discussion, and draft his reply, all without his leaving Slack.

Before Thursday, he can ask Claude to pull together relevant conversations and shared documents from the workspace. When an unfamiliar term comes up mid-conversation, Claude Tag also gives quick answers about technical concepts, industry trends or company information.